Scriptivox, according to its own listing in the Claude marketplace, turns recorded audio and video into accurate text in 119 languages. The transcripts it produces carry speaker labels, which mark who is talking, and timestamps, which mark when. The description of the output as accurate is the listing's claim about the plugin.